When a skill from a Claude plugin loads but can't get to the external tool or data it's built around, look at the plugin's connector. Skills don't wait for a connection before loading, so having one available doesn't mean its service is reachable. Open the plugin from claude.ai/customize/plugins/yours, look under **Connectors**, and connect the one it needs before running the skill or command. Access begins once the status reads **Connected**.